**I assumed a plugin synced from my Claude account would be a cut-down or cloud-hosted version in Claude Code. Which parts actually run, and where?**

All of it runs, and it runs locally. In Claude Code, a plugin runs in full on your own computer, including its skills, sub-agents, hooks, and MCP servers. That is more than you get in Claude chat, where a plugin's skills and commands work but its hooks, sub-agents, and local MCP servers don't run.

Keep in mind that a local MCP server has the same permissions as any other program you run on the machine, so install plugins only from sources you trust. Syncing from your Claude account requires Claude Code v2.1.273 or later.